**Q: For a workspace spend limit change in Anthropic's compliance feed, can I see both the old amount and the new one, or just the new one?**

Both have a field. When `GET /v1/compliance/activities` in the Compliance API returns a `workspace_spend_limit_updated` activity, which marks a change to the amount of a workspace-level API spend limit, `previous_limit_usd` holds the threshold before the change and `limit_usd` holds the threshold after it. Each value is in USD cents.

Your parser should not assume that either value is present. Both fields are optional, and each can be a number or null. If you compute the size of the increase or decrease, check first that `limit_usd` and `previous_limit_usd` both contain numbers.